"Our fixes are real, but the eval can't tell," complains the developer of an HVAC troubleshooting assistant on the Claude API. Each improvement is worth around two points, and reruns of unchanged code differ by more than that.

That chance variation is the eval's noise floor. During hill-climbing (repeated rounds of changing the app and rerunning the eval), any effect below the floor is kept or reverted largely by chance. What lowers the floor is more measurement: more reps, meaning repeated runs of each case, or more cases in the set.

When no single failure behavior clears the floor, the round's status message offers these two options. It is an offer because neither the eval set nor the budget changes mid-loop without going back to the user, who decides whether the extra runs are worth it.